**Q: Where should I test a Slack bot built on Claude Managed Agents? I'd rather not install something half-built in our company workspace.**

A: Anthropic's Slack × Claude Managed Agents quickstart recommends a Slack Developer Program sandbox, a free Enterprise Grid org with admin rights and fake users and channels. Look under Developer Program → Sandboxes, which is separate from the "agent quickstart".

1. Join the Slack Developer Program, activate via email and accept the ToS.
2. Click **Provision Sandbox** on the dashboard, pick empty or pre-loaded with fake users and channels, and click again.
3. Finish setup from the email invite, which makes you Primary Org Owner. Name the org and create at least one workspace.
4. Create your app against that workspace.